Data retention on Claude Models on Google Cloud (Anthropic managed) follows the same policy as the Claude API, and the policy's model-specific requirements come with it. One such requirement concerns Covered Models, which include Claude Opus 5.6: they require 30-day data retention unless the organization qualifies to use them under zero data retention (ZDR). For that reason, an organization's ZDR arrangement might not extend to every model it calls.